A site reliability engineer watches his company's Claude Code traffic in logs and traces. When Claude hands parts of a task to subagents, he sees many API requests and wants to know which agent sent each one and which agent is its parent.

Since Claude Code 2.1.139, that information appears in two places. API requests from subagents carry two headers:

```
x-claude-code-agent-id
x-claude-code-parent-agent-id
```

In OpenTelemetry (OTEL) traces, the `claude_code.llm_request` spans include two corresponding attributes, `agent_id` and `parent_agent_id`.

He can read the headers wherever he records request headers, or filter his spans by `agent_id` to isolate one subagent's requests and by `parent_agent_id` to group the requests of subagents that share a parent.